Developers who want a veto over what Claude does in a browser can supply a function that the SDK consults just before each call executes. The function may apply its own logic or ask a human, and its answer lets the action run or blocks it. No function means no question is ever posed. In the browser toolset, which is in beta in both the Python SDK and the TypeScript SDK from Anthropic, this function goes in the constructor option named `confirm`.